**How to connect Campaign Monitor to Claude and check a draft**

Campaign Monitor is a platform where marketers create, send and measure campaigns. Its plugin in the Claude marketplace lets a connected user review performance, learn about an audience and draft a campaign through plain-language requests. These steps lead from setup to a first audit.

1. **Decide whether you trust the developer.** The marketplace listing tells users to use plugins only from developers they trust. Anthropic does not control which tools developers make available, and it cannot verify that those tools will work as intended or that they won't change.
2. **Have the connection enabled.** This step belongs to an administrator, who turns the connection on under Settings > API & Integrations.
3. **Sign in.** After the administrator has enabled it, you sign in on Campaign Monitor's own sign-in page. The connector sees only what you can already see in Campaign Monitor.
4. **Request an audit.** An audit is a check of a campaign before it is sent. Ask: "Audit my latest draft against email best practices."
5. **Read what was flagged.** The audit raises issues like subject line length, missing preview text, and link and image problems. It changes nothing, so your draft is the same afterwards as it was before.
6. **Send outside Claude.** The connector can't send or schedule campaigns, so a request to do either will not be carried out through the plugin. Changing subscribers, changing billing and exporting subscriber data are also beyond what it can do.